Repeat customers of a dog-grooming salon book through a Claude assistant that saves notes such as coat type and preferred groomer. The developer wants to improve how those notes are written, and he has an eval of booking conversations. He isn't sure that the conversations depend on the notes at all.

A direct test exists in the `/claude-api hillclimb` workflow, to be run before choosing an eval for the loop of edits and re-runs: disable the mechanism being tuned and run the eval again. Here that means turning off the memory store and comparing the score with the baseline.

A clear drop shows that the notes drive the score. If the score barely falls, the eval isn't measuring what he is tuning, and no amount of work on note-writing will show up in the results. He would then need cases where saved notes matter.